Fifty research tasks, split evenly between English and Chinese and covering every theme of their parent benchmark, formed the test set for Anthropic's November 3, 2026, cost-and-quality measurement of Claude models on research work. Every model setting was repeated over 3 runs, with a single attempt at each task per run. Those 50 tasks are a subset of a larger pool of 132 spread across 22 domains and scored by expert-derived binary rubrics. That pool is DeepResearch Bench II, by Li et al., arXiv:2601.08536, 2026.